# Welcome Letter to a New Engineer: How We Reach Claude Through AWS

Hello, and welcome to the team.

Before you open the codebase, you should know which road our Claude traffic takes, because AWS customers have two and people often mix them up. We use **Claude Platform on AWS**, which is access to the Claude Developer Platform through AWS infrastructure. Three AWS mechanisms surround every call:

- **SigV4**, the AWS request-signing scheme, authenticates the request.
- **AWS IAM** controls who has access.
- **AWS Marketplace** handles the billing.

The other road is **Amazon Bedrock**, and what separates the two is the operator. Anthropic runs Claude Platform on AWS. Bedrock is partner-operated, meaning AWS runs the service, its release schedules vary, and it offers a subset of the features.

That difference in operator explains something you will notice quickly. Since Anthropic runs Claude Platform on AWS itself, its API surface matches the first-party Claude API with same-day parity. Please read "parity" carefully, though: a few per-feature exceptions exist, so check the platform availability of a specific feature before you design around it.

You may be asked why we didn't pick Bedrock. Our requirement was AWS-native IAM and billing together with full Anthropic API parity, and that combination points to Claude Platform on AWS. A team whose priority is Bedrock's own ecosystem would reasonably choose Bedrock. Neither offering replaces the other. They coexist, so when a colleague says "Claude on AWS", ask which of the two is meant before you copy any setup from them.